Since `claude-mythos-5-2` rejects the forced `tool_choice` values `any` and `tool`, the request has to ask for the call in words. State the instruction explicitly and leave `tool_choice` on `auto`. What comes next depends on the organization. With customer-managed encryption keys, validate the tool input in application code, because strict tool use and JSON outputs aren't available for Claude Mythos 5.2 there. Without them, mark the tools `strict: true`, or switch to JSON outputs.